Fine-grained tool streaming is supported on Claude Models on Google Cloud (Anthropic managed), the Google Cloud platform that Anthropic operates. The field associated with it is `eager_input_streaming`. One caution comes with the support: if including `eager_input_streaming` makes the API return a 400, leave the field off and send the request without it.